**Q: To get Zoom's React hooks package, I just install it by name from npm like anything else, correct?**

That isn't the route given in the React Hooks reference of the Zoom plugin, a partner-built Claude plugin in Anthropic's knowledge-work-plugins repository. It installs `@zoom/videosdk-react` in two steps. The `@zoom/videosdk` package comes first, by name, and the React package follows from a GitHub release tarball, version 0.0.1:

```bash
npm install @zoom/videosdk
npm install https://github.com/zoom/videosdk-react/releases/download/v0.0.1/zoom-videosdk-react-0.0.1.tgz
```

After that, your code imports from `'@zoom/videosdk-react'`. Check the two prerequisites before you start: the app needs React 18+, and you need a Zoom Video SDK account and credentials.